Multi-step work often needs the second request to pick up where the first one left its sandbox, for example to build a chart from a cleaned dataset that Claude wrote to disk earlier. The Claude API does not do this unprompted, because each code execution request starts in a fresh container. To continue, read the `id` from the `container` object at the top level of the earlier response and send that container ID with the next request. This practice is called container reuse.